A recipe-sharing app's maintenance script needs to swap the GitHub token on a codebase attached to an agent session. The update call asks for an identifier, but the developer saved only the session's ID and the repository URL.

In Claude Managed Agents, an attached repository is a session resource with an ID of its own. The PHP SDK returns it from `$client->beta->sessions->resources->list($session->id)`, in the `data` array of the result. The short form `$listed->data[0]->id` works only when the first entry is the repository, because the list can hold other resources and entries of type `memory_store` have no id. Printing the list shows which entry is which:

```php
$listed = $client->beta->sessions->resources->list($session->id);
foreach ($listed->data as $entry) {
    if ($entry->type === 'memory_store') continue; // has no id
    echo "{$entry->id} {$entry->type}\n";
}
```

The repository's ID then goes into `$client->beta->sessions->resources->update`.